A setup script for a Claude-based research-paper summarizer creates a Google Cloud key and grants Anthropic encrypt and decrypt permission in one command. A reviewer asks whether that single grant is everything Anthropic needs.

One binding is missing. For customer-managed encryption keys (CMEK) with Google Cloud KMS, Anthropic's service account needs two roles on the key, so the gcloud CLI command runs twice with a different `--role` each time:

```bash
gcloud kms keys add-iam-policy-binding <your-key-name> \
  --project=<your-project-id> \
  --location=<region> \
  --keyring=<your-keyring-name> \
  --member="serviceAccount:anthropic-cmek-client-us@gcp-anthropic-cmek-clients.iam.gserviceaccount.com" \
  --role=roles/cloudkms.cryptoKeyEncrypterDecrypter

gcloud kms keys add-iam-policy-binding <your-key-name> \
  --project=<your-project-id> \
  --location=<region> \
  --keyring=<your-keyring-name> \
  --member="serviceAccount:anthropic-cmek-client-us@gcp-anthropic-cmek-clients.iam.gserviceaccount.com" \
  --role=roles/cloudkms.viewer
```

The first binding grants Cloud KMS CryptoKey Encrypter/Decrypter, and the second grants Cloud KMS Viewer. Both name the key itself. The placeholders are the key's name, the Google Cloud project ID, the key's location, and the key ring's name.